`examples/python-bootstrap/` holds a runnable reference implementation of a bootstrap handler, the HTTPS endpoint that returns per-user config to the Claude for Office add-in. It is written in Python with FastAPI and includes RBAC (role-based access control) for the `skills` and `mcp_servers` keys of the response. The bootstrap command of the claude-for-msft-365-install plugin, in the anthropics/financial-services repository, points people there when they want something to copy.